One model can trail another on an eval simply because the harness running it rejects that model's tool-calling convention. Quoting the raw gap would then credit a harness bug as a difference in ability. To avoid this in a hill-climb on a Claude-powered app, look for failure modes unique to a single model and publish the score difference both counting and excluding the affected attempts. The `/claude-api hillclimb` workflow handles this by classifying failures per model as part of the failure taxonomy.